Lena, a support engineer at a travel-booking startup, has been asked to remove one former customer's user profile from the Claude API. She has the customer's email address and the startup's internal account number in front of her, and she is unsure which value goes in the request.

The beta Delete User Profile endpoint identifies the profile through a single path parameter, `user_profile_id`. It is a string holding the ID of the user profile to delete, and such IDs have the form `uprof_...`. So Lena needs the profile's own ID, and it goes at the end of the URL path:

```
DELETE /v1/user_profiles/uprof_011CZkZCu8hGbp5mYRQgUmz9
```

Before she sends that request, her team's application should stop sending the same ID.